HTTP status `401` appears in a Linked billing sandbox (Claude Platform OAuth, beta) when a request uses a customer's previous OAuth access token, which stops working within a few minutes of a refresh. At that point the client can reread the sandbox's credentials file, where the new token was written, and send the request with it. The Anthropic TypeScript and C# SDKs, when used on their own, are different: that one request fails, and you send it once more.